**Troubleshooting: wrong exception class names in Ruby and PHP Claude API clients**

*Problem.* A handler in the Anthropic Ruby or PHP SDK names a rate-limit class directly under `Anthropic`, for instance `rescue Anthropic::RateLimitError`.

*Cause.* Both SDKs place their exception classes in a dedicated errors namespace. Ruby uses `Anthropic::Errors` and PHP uses `Anthropic\Core\Exceptions`.

*Ruby fix.* Qualify each class and rescue from specific to general:

```ruby
begin
  # Claude API request
rescue Anthropic::Errors::NotFoundError => e
  # 404
rescue Anthropic::Errors::RateLimitError => e
  # 429
rescue Anthropic::Errors::APIStatusError => e
  # other HTTP errors
end
```

The remaining Ruby classes are `BadRequestError` (400), `AuthenticationError` (401), `PermissionDeniedError` (403), `UnprocessableEntityError` (422), `InternalServerError` (>=500) and `APIConnectionError` (network). `APIError` is the other base class.

*PHP fix.* Import from the full namespace and keep the same order:

```php
use Anthropic\Core\Exceptions\NotFoundException;
use Anthropic\Core\Exceptions\RateLimitException;
use Anthropic\Core\Exceptions\APIStatusException;

try {
    // Claude API request
} catch (NotFoundException $e) {
    // 404
} catch (RateLimitException $e) {
    // 429
} catch (APIStatusException $e) {
    // other HTTP errors
}
```

PHP also provides `BadRequestException` (400), `AuthenticationException` (401), `PermissionDeniedException` (403), `UnprocessableEntityException` (422), `InternalServerException` (>=500) and `APIConnectionException` (network), with `APIException` as the second base class.

*Also check.* Confirm the suffix when copying between the two languages. Ruby class names finish with `Error`, and PHP class names finish with `Exception`.